**Multi-turn conversations and resumed sessions with `query()`**

To hold a conversation over several turns in the Claude Agent SDK for TypeScript, pass `query()` an `AsyncIterable<SDKUserMessage>`, an asynchronous stream of user messages. To pick up an earlier session, set `options.resume`. These two techniques took over the work of the v2 session API, which release 0.3.142 deleted in a breaking change after a deprecation that began in 0.2.133. The names that disappeared were the functions `unstable_v2_createSession`, `unstable_v2_resumeSession` and `unstable_v2_prompt`, along with `SDKSession` and `SDKSessionOptions`.